**Malwarebytes plugin for Claude: how many tools, and what are they called?**

Six, and every name starts with the prefix `reputation-`:

- `reputation-check_link`
- `reputation-check_phone`
- `reputation-check_email`
- `reputation-whois`
- `reputation-report`
- `reputation-scan_all`

These are the tools shown on the plugin's Claude marketplace listing. That listing describes the Malwarebytes plugin as verifying links, emails, phone numbers and domains against Malwarebytes threat intelligence, returning scam verdicts, domain ownership details and risk levels, and letting users report suspicious indicators back to Malwarebytes.